**Stopping forged worker tokens after a suspected leak**

An old database backup plus a previous encryption key is enough to sign workers' tokens for self-hosted Claude Managed Agents, even after you rotated the encryption key because it might have leaked. Closing this requires a fresh signing key. While upgrading, back up the database, confirm that no server is running, and delete the stored key so the new release generates its own at startup. On an installation that's already upgraded, stop running work beforehand and start the release again afterward. The row to delete is `worker_token_key`:

```sql
DELETE FROM store_config WHERE key = 'worker_token_key';
```